A cleanup script at an e-learning company passed every trial on a nearly empty test account. Against the busy production account, the same Rust code asks the Claude API for a listing and processes only part of what is there, without any error.

The cause is how `list()` calls work in Anthropic's Rust SDK (in beta). Results come in pages, and putting `.await` directly on a `list()` call yields a single page.

To walk the complete set, the developer makes two edits. First, `.auto_pager()` goes where `.await` was on the `list()` call. Second, the script loops on the value this returns, calling `try_next().await?` each time around. The SDK then fetches all the pages, so the script needs no paging logic of its own. Awaiting directly remains correct only where one page is all the program wants.